# `/login` once for a 401 Invalid authentication credentials error

`/login` is worth running once when Claude Code shows `401 Invalid authentication credentials` and `/status` lists only a login. If the credential was revoked, the fresh login replaces it. When the same message comes back for the same login account, the account or organization is no longer active. At that point, check the account and organization that `/status` reports, and ask the organization admin to restore access.